**Do not close a run's record on the first error report**

Marking a workflow run as finished at its first error report is a mistake in Claude Managed Agents (beta). A run, the execution of the agent's multi-agent program, is over only at `workflow_run.status_ended`. Write the reported error type and message to your log, then look at the run ID. An empty ID means that no run started; otherwise keep waiting for the end. When the run does end in `error`, its result repeats what you logged from `workflow_run.error`.